"I closed the tab. Where do I see that secret again?" The operations lead at a community-radio network had just set up bucket alerts from Anthropic by point and click, and her developer needed the value that verifies them.

She was using the Claude Console, which can manage organization webhook endpoints (beta, Claude API) in place of the Admin API. This works for encryption key events and customer-owned storage events, and it requires the `admin` organization role. The controls are on the **Organization** tab of the Webhooks page, at platform.claude.com/settings/webhooks.

That tab displays the signing secret once: when an endpoint is created, or when its secret is replaced. Having missed it, she replaces the secret, copies the new value into secure storage this time, and passes it to the developer. The old secret stops working at once, so a running receiver needs the new one right away.